A handler that hears nothing in a Zoom Video SDK Web app may have been attached too early. The Zoom plugin in Anthropic's knowledge-work-plugins repository marks this sequence as wrong:

```javascript
await client.init('en-US', 'Global', { patchJsMedia: true });
client.on('command-channel-message', handler);  // WILL NOT RECEIVE MESSAGES
await client.join(topic, jwt, userName);
```

The command channel, which carries custom messages between participants, only becomes active once the session is joined. Listener registration and the call to `getCommandClient()` both have to follow `client.join()`.